An interview-practice app adds a "rewind" control so that a candidate can go back two questions and answer differently. The app lets Claude's API hold the conversation, and the developer's first idea is to point the next request at the older response.

Message threads (beta, Messages API, header `message-threads-2026-08-12` on every request) don't branch that way. A thread is append-only. Each response `id` can be continued once, and `previous_message_id` should always be the latest response `id`. The older response was already continued when the interview moved on.

For a rewind, the app takes its own copy of the conversation up to the chosen question, adds the new answer, and sends it all with `system` and `tools` in a new request with `"thread": {"type": "create"}`. Later turns continue from that response's `id`, which the app replaces after each turn.